# How to test a Claude for Government tenant restriction before rollout

A tenant restriction is active when your network proxy sets the `Anthropic-Allowed-Tenant-Ids` header, an allowlist of tenant IDs, on requests to Claude for Government. Three tests confirm that it works before you apply it broadly. Run each one from a client whose traffic passes through the proxy.

## Test 1: the block

1. Temporarily change the proxy's allowlist to a tenant ID that is not yours. Any validly formatted ID is enough, for example:

```text
Anthropic-Allowed-Tenant-Ids: umb_11111111-1111-4111-8111-111111111111
```

2. In a browser routed through the proxy, sign in to your own tenant.
3. Expect the refusal page **This account isn't permitted from this network**.
4. Send a direct API request under the same setting. Expect HTTP 403 with `tenant_restriction_violation`.

## Test 2: normal access

Put your real tenant ID in the proxy's allowlist and repeat the request. This time it should succeed.

## Test 3: overwrite, not append

The proxy must remove any copy of the header sent by the client before setting its own. To check this, set the proxy's allowlist back to an ID you do not own, and have the test client add its own `Anthropic-Allowed-Tenant-Ids` header containing your real tenant ID.

| Status | Meaning |
|---|---|
| 403 | Correct: the proxy's value won. |
| 400 | Two headers reached the server. |
| 200 | The client's value reached the server. |

For a 400 or 200, change the rule to your gateway's "set" or "overwrite" action in place of "append" or "add". Restore your real allowlist when testing ends.